**I want Claude spans printed in my terminal from a C# app. What gets installed?**

*Small console tool, first time using OpenTelemetry. We haven't picked an observability vendor, so local output is all I need for now.*

Two `dotnet` commands cover it. Add the Anthropic C# SDK, whose package is named `Anthropic`:

```bash
dotnet add package Anthropic
```

Since your tool doesn't use the OpenTelemetry SDK yet, install it with the console exporter too:

```bash
dotnet add package OpenTelemetry.Exporter.Console
```

That exporter prints spans, which lets you look at them before you connect an observability platform. Had the app already been using the OpenTelemetry SDK, the second command wouldn't be needed. Once you choose a platform, replace the console exporter with an OTLP exporter that points to it.